**Q: Since the social-content-engine skill in Anthropic's Small Business plugin schedules my social posts in HubSpot, I figure it queues the campaign emails too?**

It doesn't. The social-content-engine skill never stages email copy, on any path. Claude is told to present the approved subject, preheader and body inline, grouped by send date, so that you can paste them into whatever you send from. The skill's example of the grouping reads:

```
Jul 11 — "Your service plan renews Aug 1"
Aug 5  — "Two tune-up slots left this month"
```

The skill treats that as the whole handoff. It instructs Claude not to offer to send the email and not to build a Canva design for it.